**A comment on a GitHub pull request into a repository you can't push to**

Say your GitHub pull request targets a repository where you lack the ability to push, and Claude is following up on it from your Claude Code session. Once another person leaves a comment or a review, that follow-up, known as a watch, comes to an end. When the comment or review is already there, no watch can begin in the first place, whether through `/steward` or after `/ship`. A review of your change by `/ship` is still possible.